**I'm building our AI security server and assumed it receives everything the model sees, system prompt included. True?**

That assumption is wrong. Inference hooks, available to Claude Enterprise organizations, govern the inference requests behind a user's conversation or session, and send them to your server for an allow or deny verdict. System prompts and tool definitions are never part of what's sent.

Some user-supplied content may also fall outside inspection. When a user provides something outside a message, your server might not get to check it. Examples are saved preferences, project instructions, project documents, and selected code. Rules you write for the server shouldn't depend on seeing those.